**Can someone give me a copy-paste curl command to stop a work item in a self-hosted environment? I'm using a plain Anthropic API key.**

This calls the beta Stop Work endpoint on the Claude API:

```bash
curl https://api.anthropic.com/v1/environments/$ENVIRONMENT_ID/work/$WORK_ID/stop \
    -H 'Content-Type: application/json' \
    -H 'anthropic-version: 2026-10-21' \
    -H 'anthropic-beta: managed-agents-2026-04-01' \
    -H "Authorization: Bearer $ANTHROPIC_API_KEY" \
    -d '{}'
```

Set `ENVIRONMENT_ID` to your environment's ID, `WORK_ID` to the ID of the work item to stop, and `ANTHROPIC_API_KEY` to your key, which is sent as a bearer token. The empty body leaves the `force` parameter at `false`, so the shutdown is graceful. This address and authentication apply to the Claude API itself; Claude Platform on AWS and Google Cloud (Anthropic managed) use different URLs and credentials.